**`AddSource("com.anthropic.sdk.csharp*")` in the Anthropic C# SDK**

`com.anthropic.sdk.csharp*` is the source pattern that an OpenTelemetry tracer provider subscribes to in order to receive spans from the Anthropic C# SDK, the .NET client for the Claude API. Pass it to `AddSource` on the provider builder, attach an exporter, and build. With `AddConsoleExporter()`, each span is printed to the console.

```csharp
using Anthropic;
using OpenTelemetry;
using OpenTelemetry.Trace;

using var tracerProvider = Sdk.CreateTracerProviderBuilder()
    .AddSource("com.anthropic.sdk.csharp*")
    .AddConsoleExporter()
    .Build();

AnthropicClient client = new();
```